Which key does a weekly "who can do what in Claude" report need? A developer at a hotel group is setting one up for the company's Claude Enterprise organization. Because the paths start with `rbac_`, she assumes the group scope, `read:rbac_groups`, is the one to request.

The report reads custom roles, and those reads use the member scope. In the Claude Enterprise Admin API, all three of these calls require `read:members`:

- `GET /v1/organizations/rbac_roles`
- `GET /v1/organizations/rbac_roles/{rbac_role_id}`
- `GET /v1/organizations/rbac_roles/{rbac_role_id}/permissions`

They work with an organization-level key, and the catalog that comes back is that organization's own. She creates an Enterprise Admin API key carrying `read:members`. A key with the read-only `read:org_audit` scope can call these `GET` endpoints too. The `read:rbac_groups` scope belongs to the group `GET` endpoints.